**How to approach a healthcare workflow with Claude**

These steps arrange what Anthropic says on its healthcare solutions page for Claude into a planning sequence.

1. **Get access.** Healthcare customers can reach Claude through Claude for Enterprise and through the Claude Platform.

2. **Connect the reference data.** Connectors link Claude to outside data. For healthcare, Claude can connect to the CMS Coverage Database, ICD-10, the NPI Registry or PubMed. Anthropic describes its connectors as gathering coverage policies, coding systems and clinical guidelines in one place. Its sample prior authorization review shows how three of them divide the work. The audit trail attributes the NPI lookup to the NPI Registry MCP, the ICD-10 validation to the ICD-10 Database MCP and the coverage search to the CMS Coverage Database MCP.

3. **Adapt a sample skill.** Anthropic offers sample skills as a starting point for customizing workflows. An organization tailors the workflow with its own policies, data and use cases.

4. **Verify before acting.** Anthropic says that Claude is built on HIPAA-ready infrastructure with safety guardrails designed for healthcare, and that its answers can be traced back to their source. The stated purpose of that traceability is to let a user check an answer before acting on it. Anthropic's sample appeal review for an insurance claim ends with a matching notice: "Requires reviewer sign-off before member notification."